**How to run a focused session with bar-prep-questions**

The bar-prep-questions skill, part of the law-student plugin in Anthropic's claude-for-legal repository, has a session mode for practicing a set number of bar exam questions on one subject.

1. **Start the session.** The `--session <n>` argument runs N questions on a specific subject and tracks your performance. Phrasing such as "let's do 5 questions on Contracts", "run me 10 Evidence questions" or "/law-student:session Evidence 10" can also trigger it.

2. **Confirm the setup.** The skill has Claude confirm the subject, the number of questions, and the format: MBE (Multistate Bar Examination multiple choice), essay, or mixed. One more question comes when two conditions both hold: your jurisdiction has a state-specific component, and the subject is one where rules diverge (Evidence, PR or professional responsibility, Civ Pro, Criminal). You then choose among the UBE/majority rule, the state-specific rule, or a mix.

3. **Answer one question at a time.** The questions lean toward subtopics you have missed before, which Claude reads from `session_history`, the log of earlier sessions. After each answer you see the correct choice and the reason each wrong choice is wrong, with the skill's jurisdiction handling applied.

4. **Read the report.** It gives your score, the questions missed, the 2-3 weak subtopics where misses clustered, your strong subtopics, the pattern against prior sessions, and a study plan update with the next scheduled session. The template's example of a persistent problem reads: "Hearsay exceptions missed in 3 of last 4 sessions — this is stuck. Route to /law-student:socratic-drill."

The results are written to `study-plan.yaml` under `session_history` so that the study plan adapts.